A developer adapting a deal recap for his firm has forty funding rounds and plans to fetch the details one by one. The funding-digest skill in the S&P Global plugin advises otherwise. It collects all `transaction_id` values, the identifiers of individual rounds, from the successful funding-round results and enriches them with detailed round information:

```
get_rounds_of_funding_info_from_transaction_ids(
    transaction_ids=[all_funding_ids]
)
```

The skill tells Claude to pass all the IDs in a single call, or a small number of calls, rather than one call per transaction. Its stated reason is that the tool handles batches efficiently. The developer's forty rounds would go in together instead of as forty separate requests.